An Enterprise admin looking for sessions from Claude's Excel add-in will not find that activity in the Enterprise audit logs. The sessions are available through a different feature, provided the organization has enabled it: the Compliance API. Once it is enabled, Claude for Excel sessions are covered without extra configuration, using the same Compliance Access Keys. Audit logs and the Compliance API are two distinct features.